A member uploads a custom Skill to Claude Cowork and tries it before the security check has finished: the Skill is blocked. It stays blocked if the check ends in failure. Should it pass with a warning, the member can use the Skill, and a caution notice stands in front of it. These outcomes, which apply in claude.ai too, come from Skill content scanning, a feature Claude Enterprise organizations can turn on.